A systems administrator keeps an internal inventory of every integration his colleagues turn on. Someone has asked to link Claude to the firm's records software, and he needs to write down how many tools come with it and what they are called.

The request is for the Intapp Celeste connector, a Claude Marketplace listing that lets Claude search, create and update records across the Intapp Celeste portfolio. It provides 17 tools in total. Ten of them share the prefix `dc_`, so they form a natural group in his inventory:

```
dc_list_objects
dc_list_fields
dc_find_records
dc_entry
dc_lookup
dc_aggregate
dc_check_duplicates
dc_create_record
dc_update_record
dc_query
```

The other seven tools have names without that prefix, among them `search_companies` and `research`. He records ten prefixed tools and seven unprefixed ones under the Intapp Celeste entry.